**Does it matter what I call my API key?**

*The Claude Console wants a name when I create a key. I'm doing the Claude Academy course "Building with the Claude API". Can I type anything, or is there something I'm supposed to enter?*

The Name field in the Create key dialog is there so that you can identify the key later. The course suggests 'Anthropic Course', which will tell you at a glance what the key was made for when you come back to it.

The name won't help you recover the key's value. The Claude Console shows the full Anthropic API key only once, so copy it when it's created.